# The React `Chat` Component in the Zoom Plugin's Video SDK Example

The partner-built Zoom plugin in the anthropics/knowledge-work-plugins repository carries a chat example for the Zoom Video SDK for Web at `skills/video-sdk/web/examples/chat.md`. One part of it is a TypeScript React component named `Chat`, which imports `VideoClient` and `ChatPrivilege` from `@zoom/videosdk` and receives a single prop, `client`, of type `typeof VideoClient`.

```typescript
interface ChatProps {
  client: typeof VideoClient;
}

export const Chat: React.FC<ChatProps> = ({ client }) => {
```

Chat operations go through the ChatClient, which the component obtains with `client.getChatClient()`. That call only works after `join()`, so the session has to be joined before the ChatClient is requested.

## Data and state

Each message follows the `ChatMessage` interface: a string `id`, the `message` text, a `sender` object with a numeric `userId` and a `name`, a numeric `timestamp` and a boolean `isPrivate`. Five pieces of state sit in the component. They hold the messages, the input value, the chat privilege, the receivers (the users who can be sent a message) and the selected receiver. The privilege begins as `ChatPrivilege.All`, while the selected receiver has type `number | null` and begins as null.

## Loading and subscribing

A `useEffect` whose dependencies are `[client, chatClient]` first fills the state from the SDK:

```typescript
setMessages(chatClient.getHistory());
setReceivers(chatClient.getReceivers());
setPrivilege(chatClient.getPrivilege());
```

After that, the effect registers handlers through `client.on` for four events: `chat-on-message`, `chat-privilege-change`, `user-added` and `user-removed`. The cleanup function that it returns detaches those same four handlers with `client.off`.